Token usage on a tabletop-game rules assistant is high because its developer set effort to high on the Claude API as a safety margin and never tested anything lower.

The margin may be paying for nothing that can be measured. In one measured Claude model family, single-run screens scored the high effort notch below the low notch. The difference sat inside the measured noise band of about ±6, so the honest reading is a tie and not a win for low effort. The cost was not tied: high effort used 1.7× the tokens. Since that result comes from one family on single runs, the developer should run the rules eval at lower effort, compare any score gap with the noise of repeated runs, and re-check cache health (`cache_read_input_tokens` nonzero) after each effort change.